The literalism of Claude Opus 4.8, its habit of reading a prompt as written without generalizing instructions or inferring unstated requests, has a practical upside: precision and less thrash. It generally performs better in three kinds of work. These are API use cases with carefully tuned prompts, structured extraction, and pipelines where you want the behavior to be predictable.